**The `ema_issuer:manage` authorization request in express admin setup**

Express admin setup is the optional, recommended way for a customer administrator to register a trusted issuer for Enterprise Managed Auth (the Claude Team and Enterprise feature that connects users to a connector without OAuth consent screens). The flow opens with an OAuth authorization request from Claude to the connector's authorization server. It asks for the `ema_issuer:manage` scope, names the MCP server in `resource`, carries an opaque `state`, and uses PKCE with `S256`:

```http
GET /authorize?response_type=code
  &client_id=your-registered-client-id
  &redirect_uri=https://claude.ai/api/mcp/auth_callback
  &scope=ema_issuer:manage
  &resource=https://mcp.example.com
  &state=opaque-value
  &code_challenge=pkce-challenge&code_challenge_method=S256
```